`audience`, `workspace_id` and `applies_to_all_workspaces` are settings on a Claude API Workload Identity Federation rule, managed in Terraform as `anthropic_federation_rule`. Set `audience` only if your workloads mint tokens with a custom audience. For workspace coverage, prefer `workspace_id`, and turn to `applies_to_all_workspaces` only when the rule must apply to every workspace in the organization.

```hcl
workspace_id = anthropic_workspace.research.id
```